**Where should my error handling go for a mistyped file ID in Claude Managed Agents? I figured the agent would hit it halfway through the task, so I've been watching for it there.**

Move it to session creation. Files, GitHub repositories and memory stores are attached to a session as *resources*, and those get resolved while the session is being created. A bad `file_id` or a repository that can't be reached therefore shows up on the create call and not mid-run. In TypeScript, this is the call to guard:

```ts
const session = await client.beta.sessions.create({
  agent: agent.id,
  environment_id: envId,
  resources: [
    { type: "file", file_id: file.id, mount_path: "/data.csv" }
  ],
});
```

The `file_id` comes from uploading the file through the Files API beforehand.